**Automating setup of the Endor Labs CLI**

Getting the Endor Labs CLI, named endorctl, ready for use involves installing it, authenticating it, and configuring it. Claude Code users can have those three steps automated by a plugin from the Claude plugin marketplace. That plugin is listed under the identifier `ai-plugins` and carries the title Endor Labs Agent Kit.